Per-request payer selection in Linked billing (beta on the Claude API) means that a linked customer's usage need not all go to one party. The developer can bill a portion to the customer's Claude organization and cover the remainder from its own. One exception removes the second option: if Anthropic has limited the developer's organization to billing customers, the developer can't pay for requests itself.